Walking past a developer's screen, a security administrator at a health-tech company sees Claude Code in the terminal acting without the usual approval prompts. He had expected the company's setup for patient data to prevent that.

The developer is using bypass permissions mode, one of the modes that let Claude act with fewer approvals. The company's Claude Enterprise organization has the HIPAA configuration applied, the setting that brings local Claude Code and Cowork under its Business Associate Agreement (BAA) with Anthropic. In the terminal and the Code tab of Claude Desktop, bypass permissions mode is covered under the BAA and available unless managed settings turn it off.

Covered means only that the BAA applies, and allowing the mode is the organization's decision. To disallow it, the administrator turns it off through managed settings.